The thinking configuration's `display` field on the Claude API selects among three kinds of streamed output for the time a model spends thinking:

- nothing readable, which can let the final text start sooner;
- a readable summary, which fits a chat UI;
- short progress notes, which some models write between tool calls and which fit an agent UI.

Exact values, supporting models and defaults are model-dependent, so they should be checked for the model that the application runs.